**Add the new key early, remove the old key late**

An identity provider that publishes a signing key and uses it immediately can see its tokens rejected by Claude Platform while Anthropic's cached keys refresh. To swap keys without that gap, let 15 minutes or more pass between publishing the replacement and first signing with it. The retired key should stay published until its tokens have expired. Both steps act on the issuer's JWKS, the public key set that Workload Identity Federation fetches and caches for issuers registered in `discovery` or `explicit_url` mode.